Players of a tabletop role-playing companion app can end a campaign, and the product design says that the campaign's conversation with the game-master agent goes away at that point. Right now the Ruby backend merely hides it from the menu.

In Claude Managed Agents, each such conversation is a session, created from a persistent agent and an environment. The Ruby SDK deletes one with a single call in the beta namespace, taking the session ID as its argument:

```ruby
require "anthropic"

client = Anthropic::Client.new

client.beta.sessions.delete(session.id)
```

The backend needs to have stored the session's ID, which looks like `sesn_abc123`, alongside the campaign record. The game-master agent is a separate object that is created once, so the app keeps passing its stored ID to `client.beta.sessions.create` for new campaigns.